**Q: What could go wrong if I send a customer-held-bucket account's traffic from a project that already has an EFS bucket configured?**

The requests might fail, or the end customer's data might never reach their bucket. For Enterprise Frontier Safeguards (EFS, beta) on Claude Models on Google Cloud (Google managed), an end customer who holds their own key and bucket needs different sending projects. Don't use the project where your platform saved its own bucket. Ask your Anthropic account team to set up the Google Cloud projects that send this customer's Messages API requests. Each of those projects must have no EFS bucket set, and no other organization can use it for EFS; breaking either condition carries the same risk.